"Did my proposal-writing skill ever get in, and which draft did they look at?" a sales engineer asks the workspace administrator. The administrator has no notes from the review and needs a reliable answer.

She finds it in the Compliance API activity feed, `GET /v1/compliance/activities`, under the type `org_library_submission_resolved`. That activity is recorded when a member's skill or plugin submission to the organization library was accepted or denied, or when an accepted one finished publishing. The `decision` field is "accepted", "denied" or "unspecified". For an acceptance, `destination_marketplace_id` identifies the marketplace that the submission was accepted into; on a denial it is empty. The draft question is settled by `source_plugin_version_id`, which is the exact version that was decided on. She can narrow the feed this way:

```http
GET /v1/compliance/activities?activity_types[]=org_library_submission_resolved
```